**Halving the wait on an image-heavy Claude conversation**

A conversation opened with 16 scanned pages (87,297 prompt tokens) saw its time to first token on follow-up calls fall from 1.27s to 0.63s when each request shrank from 22.3 MB to 0.3 KB. Smaller conversations gained less: 0.82s became 0.48s at 8 pages, and 0.61s became 0.40s at 4. The Claude Cookbook reported these figures on November 2, 2026, using Haiku 5.5 with low effort, thinking disabled and prompt caching enabled. The change behind them was adding a Claude API message thread, a beta feature. Such timings can differ from run to run.